**Which organization settings can block `/web-setup` in Claude Code?**

*I got `Cloud sessions are disabled by your organization's policy`. What triggers that, and are there other org-level blockers?*

That message appears when your organization's `allow_remote_sessions` policy is off. Claude Code hides `/web-setup` in that case, and submitting it returns the text you saw. Before Claude Code v2.1.268, the same situation returned `Unknown command: /web-setup`, so on an older CLI that generic error can also point to the policy.

The command is also hidden when an Enterprise organization has Zero Data Retention enabled or has the HIPAA configuration applied. Separately, Team and Enterprise plans hide it by default until an Owner turns on the Quick setup toggle.